The auto-paginating iterator is the Anthropic PHP SDK's answer to the paginated list methods of the Claude API. A list method hands back its results one page at a time, and each list response in the PHP SDK carries an iterator that fetches the following pages on your behalf. You write one `foreach` loop, and your code never has to ask for the next page itself.

```php
$client = new Client();

$page = $client->beta->messages->batches->list(limit: 20);

foreach ($page->pagingEachItem() as $item) {
    echo $item->id, PHP_EOL;
}
```